**Surely there's some clever client-side way to swap in a summary and keep Claude Fable 5.2's thinking on the turns I retain?**

Not without the `compact-2026-09-04` beta (on-demand compaction). On the Claude API, a `thinking` block's `signature` records every message before it. Tier 3 (recurring) patterns, namely tail-kept compaction, background compaction, rolling truncation and a rewritten pinned document, have no append-only client-side form outside that beta. You can send `drop_block` from the swap onward, which makes the API drop mismatched blocks instead of failing, or you can strip the thinking from the kept turns. Either way that reasoning is gone, and re-creating dropped reasoning can increase output tokens. The recommended shape is simple compaction, done synchronously.